Attaching disposition sets to a Zoom Contact Center queue needs `contact_center:write:queue_disposition_set:admin`, detaching one needs `contact_center:delete:queue_disposition_set:admin`, and listing them needs `contact_center:read:list_disposition_sets:admin`, per the granular OAuth scopes reference in the Zoom plugin for Claude. Individual queue dispositions are listed through `contact_center:read:list_dispositions:admin` and unassigned through `contact_center:delete:queue_disposition:admin`. For assigning them, the reference prints a scope containing a space: `contact_center:write:queue disposition:admin`.